**What a Managed Agents session budget counts**

A session budget in Claude Managed Agents (beta) measures model token cost at public list price. The total covers all threads in the session, and subagent threads are included. Negotiated discounts play no part in the calculation, which means the cap fires at or before the point where the actual charge reaches the same figure. Anyone can reproduce the tracked number by combining the token counts in `session.usage` with the public rate card.